**Q: What does disabling `web_search` in the Claude M365 add-ins actually remove? Only search, or code execution too?**

When `web_search` is listed in the `disabled_features` configuration key, the Claude for M365 add-ins lose three things: the built-in web search tool, the built-in web fetch tool, and the web search toggle that users see. Queries from those built-in tools are served by Anthropic's search provider.

Code execution is unaffected. Server-side code execution has its own slug, `code_execution`, which you would list separately if you wanted it removed.

You can set `web_search` org-wide as part of a comma-separated manifest parameter, or return it per user in a JSON array from a bootstrap endpoint.